`._input().convert(MyInput.class)` turns the arguments of a Claude tool call into a typed Java object. It applies to `ToolUseBlock` and `ServerToolUseBlock`, the non-beta blocks of the Anthropic Java SDK, neither of which defines `.input()`. The target class must be a record or have `@JsonProperty` on its fields.

```java
record MyInput(String city) {}

MyInput args = toolUse._input().convert(MyInput.class);
```

Here `toolUse` is either kind of block. Passing `Map.class` to `convert` yields a generic map when no dedicated class is wanted.